A founder with no legal training finds a copycat selling under a similar name and wonders whether an IP tool will let him do anything. The cold-start-interview skill of the ip-legal plugin, in Anthropic's claude-for-legal repository, has Claude tell non-lawyers, with or without attorney access, that every feature is available: research, review, drafting, tracking. This is said once, not on every output. Two things change. Outputs are framed as research for attorney review rather than verdicts, so instead of "send the C&D" he gets the draft cease-and-desist, the factors cutting both ways and questions to ask first. The plugin also pauses before steps with legal consequences (sending an assertion letter, filing a takedown, filing a mark, making a clearance call), asks whether he has reviewed with an attorney, and prepares a short brief to make that conversation fast.